**Q: Our coding assistant on Claude Fable 5.1 swaps its system prompt when the user moves from "plan" mode to "build" mode. The messages stay the same, so caching and thinking should be unaffected, correct?**

Not correct: the system prompt counts. The Claude API's prefix check accepts a thinking block only while everything before it is unchanged, and changing the system prompt mid-session fails that check. Two other common harness habits fail it too: injecting a per-turn reminder and later removing it, and summarizing older turns in place.

Each of these three changes has a second cost. It invalidates the prompt cache from the changed point onward. For your mode switch, leave `system` as it is and append a mid-conversation system message carrying the new instructions.